**Q: What fields are in the deadline block from `/legal-clinic:client-intake`?**

The client-intake skill in Anthropic's claude-for-legal legal-clinic plugin emits each deadline as a fenced code block that the student can copy, with every field pre-populated from the intake. There are seven fields: `case` (a case slug or client-last-name keyword), `type`, `description` (one line on what is due), `due`, `source` (the triggering event plus a statute or rule cite), `owner` (the student's name) and `warnings`, which is set to `[14,7,3,1]`. The template is:

```
/legal-clinic:deadlines --add
  case=[case slug or client-last-name-keyword]
  type=[response|hearing|statute-of-limitations|discovery|cure-period|filing-window|notice|other]
  description="[one-line description of what is due]"
  due=[VERIFY — student + supervisor compute from triggering event]
  source="[triggering event + statute/rule cite, e.g., 'UD complaint served 2026-05-04, CCP § 1167']"
  owner=[student name]
  warnings=[14,7,3,1]
```